An IT administrator at a manufacturing firm gets a ticket: the in-house tool that streams Zoom meeting media tries to connect, hangs, and eventually gives up. The developer mentions that the tool saves the server address and reuses it later.

The troubleshooting guide for Zoom RTMS in the partner-built Zoom Plugin for Claude (repository anthropics/knowledge-work-plugins) lists three possible causes of a WebSocket connection timeout: network issues, a firewall blocking WebSocket, and an expired server URL. It pairs them with three fixes:

1. Check network connectivity.
2. Ensure the firewall allows WSS, the secure WebSocket protocol.
3. Use a fresh webhook payload, and do not cache URLs.

The administrator can handle the first two. The third falls to the developer, because a stored server URL may have expired by the time the tool uses it.